Finding uncategorized entries and spotting duplicates in a month of QuickBooks books both work from line-item detail, meaning the individual transactions for the period. In Anthropic's small-business plugin, the month-end-prep skill gets that detail by having Claude pull a transaction register for the target month. The report it names for this job is Transaction List by Date, and an equivalent report can stand in for it.